**Multilingual classification with Claude**

Multilingual moderation with Claude means classifying user-generated content in various languages without separate models or extensive translation processes. This streamlines moderation for global customer bases. By comparison, traditional machine learning typically requires a separate model or extensive translation for each supported language. Human moderation requires hiring a workforce fluent in every language that the application supports.